**Q: I want to stop a group from spending its shared Claude budget for now. I assume "Paused" does that?**

It doesn't. For a pooled group budget (a group's shared monthly amount, in beta on Claude Enterprise plans), "Paused" keeps the amount but stops enforcing it until you select "Set amount" again.

To freeze the group, open "Edit limits" from the group's row menu in Organization settings > Usage and set the pooled budget to $0. Members can then no longer spend from that pooled budget.

To remove the pool altogether, select "No pooled budget." Be aware that removing the group's spend limit also removes the group's pooled budget.